A technical writer has been asked to review the instructions given to a demo assistant that her team runs on Cloudflare. She wants to read the words the model receives, and also to see where its settings are kept, without digging through application code.

Her team uses the webhook-demo in the `anthropics/claude-quickstarts` repository, under `managed-agents/self-hosted-sandboxes/webhook-demo/`. The whole agent is one Markdown file there, `agents/webhook-demo.md`. The file has two parts. Its frontmatter, the block at the top of the file, is the agent's configuration. The prose beneath it is the agent's system prompt, which is the text she came to review. Because this one agent is shared by the `cloudflare-containers/`, `cloudflare-worker/`, `daytona/`, `modal/` and `vercel/` providers, the prompt she reads is the same whichever of them is deployed.